SEP-1302, a Model Context Protocol (MCP) proposal created on 2025-08-05, responded to a community that had organized itself into separate systems. The Steering group had long managed collaborative groups through Discord channels such as security, auth and agents. The "CWG Discord" ran a semi-formal process for grassroots initiatives such as hosting, UI, tool-interfaces and search-tools. Once SEP-994 resulted in the merging of the Discord communities, SEP-1302 aimed to unify these initiatives, standardize how groups are created and retired, and distinguish working groups from interest groups.